**Q: I assume the MegaScenes Image Generator plugin for Claude sends my prompt to an AI image model behind the scenes. Right?**

No. The marketplace listing for MegaScenes' Image Generator plugin says: "Pattern tiles composed without a generative media model." A generative media model is the kind of system that synthesizes a picture from a prompt, and this plugin does not use one to compose its tiles. It puts each modular pattern tile together from elements that are spelled out explicitly, namely shapes, repetitions, layout and palette. Despite the name Image Generator, the method is assembly from specified parts.